**What a text-only helper hides in a Claude API response**

Many Python programs reduce each response from the Anthropic SDK to a string:

```python
text = next((b.text for b in response.content if b.type == "text"), "")
```

`response.content` is a list of typed blocks, and this line keeps only the first text block. Three kinds of information never reach the caller of such a helper.

The first is the `compaction` block. Compaction is a beta feature, available on Fable and Mythos 5, 5.1 and 5.2, Opus 4.6+ and Sonnet 4.6+, that summarizes earlier context server-side. The block it returns must travel back on subsequent requests, so the history takes the full list:

```python
messages.append({"role": "assistant", "content": response.content})
```

The second is the `fallback` block. With server-side refusal fallbacks (the beta `fallbacks` parameter, recommended for `claude-fable-5-2`), the API re-runs a declined request on another model. The content then holds one `fallback` block for each model that ran and declined the turn:

```python
for block in response.content:
    if block.type == "fallback":
        print(f"{block.from_.model} declined; {block.to.model} continued")
```

The Python attribute is `from_`, with a trailing underscore. Sticky turns, which the fallback model serves through sticky routing, contain no such block, so its absence does not prove that the requested model answered.

The third lies outside `content` altogether. The `stop_reason` field tells whether the turn needs more work. A value of `tool_use` means that Claude wants a tool called: the program executes it and continues. A value of `pause_turn` means that the model paused in an agentic flow and can be resumed.